**Console hooks and status line both missing in Claude Code**

A developer may find that the hooks and the status line that an admin defined in the Enterprise Admin Console's Claude Code JSON are both inactive in the terminal. One cause is that the computer doesn't accept that organization's commands, which stops `hooks` and `statusLine` together. To confirm this cause, the developer runs `/status` in Claude Code and looks for the wording `runs commands only from the organization whose commands ran here first`.